Joining a game studio, Kenji has to add a leaderboard to a large codebase he has never seen, and he wants it examined from several angles. Phase 2, Codebase Exploration, of the `/feature-dev` command in the Feature Development Plugin (anthropics/claude-plugins-official) aims to understand relevant existing code and patterns at both high and low levels.

Claude is told to launch 2-3 code-explorer agents in parallel. Each one traces through the code comprehensively to understand abstractions, architecture and flow of control, and each targets a different aspect, such as similar features, high-level understanding, architectural understanding or user experience. One example prompt in the command reads:

```
Find features similar to [feature] and trace through their implementation comprehensively
```